A landscaping company opened its customer-support account only last month, and nobody has filed a support request there yet. The owner asks Claude for a report on what customers are saying and wonders whether the empty account will break the run or produce an alarming message.

The review-reputation skill in Anthropic's Small Business plugin, kept in the GitHub repository anthropics/knowledge-work-plugins, treats this as a normal result. When HubSpot returns 0 tickets, the skill tells Claude to write one line in the report's Sources section and continue:

`HubSpot tickets: 0`

Test portals and new accounts legitimately have 0 tickets, and a warning about them creates noise and erodes trust. Claude is told to flag a problem with the connector, the link between Claude and HubSpot, only if authentication itself fails. An empty ticket list alone gives the landscaper no reason to check connections or permissions.